**Which guideline files ship with the internal-comms skill in anthropics/skills, and what is each one for?**

The internal-comms skill in Anthropic's GitHub repository anthropics/skills names four guideline files, all in its `examples/` directory. A guideline file holds the instructions for formatting, tone and content gathering that Claude is told to follow.

- `examples/3p-updates.md` is for Progress/Plans/Problems team updates.
- `examples/company-newsletter.md` is for company-wide newsletters.
- `examples/faq-answers.md` is for answering frequently asked questions.
- `examples/general-comms.md` is for anything else that doesn't explicitly match one of the other three.

Three of the files each serve one type of internal communication, while `examples/general-comms.md` is the catch-all for the rest.